A missing `request completed` line is one of the failure outcomes when you verify a Claude Enterprise MCP tunnel. The `mcp-proxy` service writes that message for finished requests, and on Docker Compose you search for it within 2 minutes of the test call:

```bash
docker compose logs --since 2m mcp-proxy | grep "request completed"
```

If nothing in the output corresponds to the call, respond as you would to an unexpected status and find where the request failed.